**Is an SDK mandatory for giving Claude tools, and is any platform still in beta?**

An SDK isn't the only route: a working cURL setup also meets the prerequisite, together with a Claude API key. None of the supported platforms lists the feature as beta. Microsoft Foundry, Amazon Bedrock and its bedrock-runtime variant, Claude Platform on AWS, the Claude API, and Claude Models on Google Cloud in both the Google managed and Anthropic managed forms all carry defining tools as a stable feature.